A travel startup runs an agent that compares hotel prices in a real browser. The team restricted it to three booking sites, yet the proxy logs show traffic to an unrelated host after Claude clicked an ad link.

The team uses the browser toolset, a beta class in the Anthropic Python and TypeScript SDKs that connects Claude's browser use tool to a driver, the code that operates the browser. Its URL policy (`url_policy` in Python, `urlPolicy` in TypeScript) checks only the URL in a `navigate` call. A clicked link, a submitted form, a redirect, or an image or script on an allowed page never passes through it, so each can reach a host the policy would refuse.

The fix is to block those hosts with egress rules, meaning outbound network rules on the browser's container that allow connections only to the hosts the task needs.